Claude Code Action restricts, by default, which branch Claude can push to. Claude may push only to the branch it was set up on. For an issue or a closed pull request, that is a new branch. For an open pull request, it is the branch of that PR. The action's documentation records this under the limitation "Push to Other Branches."